**Q: I'm researching a topic where people disagree, and I don't want an answer built on a single article. Can Claude pull from several places in one reply?**

It can, and asking for multiple sources is a recommended way to use web search in the Claude apps. With web search enabled on a supported model such as Fable 5.2 or Sonnet 5.5, Claude can gather information from various sources and synthesize it into a comprehensive view. A prompt like "Use web search and draw on several sources about the latest developments in quantum computing" makes the request clear. The reply is conversational and includes direct citations, source links for further reading, and relevant quotes when appropriate.